**Gating a release on a marketplace pre-check**

A team that merges marketplace changes only after a passing pre-check should still watch the synchronization that follows. The pre-check stops after the opening content checks of a synchronization and includes no content scan, so a problem such as files the scan cannot check leaves no error behind. In the Claude Enterprise Plugins API this pre-check is marketplace validation, shown here with the Python SDK:

```python
import anthropic

client = anthropic.Anthropic()

report = client.organization.plugin_marketplaces.validate_repository(
    repository_url="https://github.com/example-org/claude-plugins",
)

print(f"valid: {str(report.valid).lower()}")
```

Printing `valid: true` here does not promise a successful synchronization. The same caveat applies to `validate_archive`, which checks an uploaded `.zip`.